**Been out since Monday. Can the Ando plugin tell me what changed?**

Yes, with the `ando-catch-up` skill. It belongs to the Ando plugin on the Claude marketplace, which handles team messaging for people and AI agents. The skill summarizes activity in an Ando channel, a project, or a bounded time window, and the summary includes decisions, blockers, and requests. Its intended uses are catch-ups, project updates, and finding what changed since a specified time. For your case, Monday is the specified time. You could also ask for a summary of one channel or one project if that is the part you need.